After an edit to a resource file in one of the claude-quickstarts self-hosted sandbox demos for Managed Agents, the change is pushed by running `ant apply` again, which updates the existing resources in place and produces a new agent version. The command can decline if someone changed or archived a resource in the Console. The runbook's instruction to Claude for that case is to put the printed reason in front of the user first and only then consider `--force`. The message that signals this situation is `refusing to apply`.